**True or false: four claims about the self-hosted Claude Managed Agents Compose stack**

The claims below concern the Docker Compose setup, which runs the server, a PostgreSQL database and a pool of workers on one development machine. A worker runs a session's sandbox container, where the agent's tool calls execute.

**"Stopping the stack loses my sessions' files."** False. The stop command removes the containers only:

```bash
docker compose down --remove-orphans
```

The database stays, and so do the volumes that hold the sessions' files.

**"A session costs no worker until I send it something."** False. The worker is assigned when the session is created, provided one is free. If no message ever arrives, the session may keep that worker for up to an hour, which is how forgotten sessions drain the pool.

**"The server waits for another container before it starts."** True. The `migrate` container runs once to create the database tables, and it has to finish with exit status `0` before the server starts. When the server never comes up, read that container's output:

```bash
docker compose logs migrate
```

**"Any release archive works with the Compose quickstart commands."** False. Look for a `compose` directory in the archive. Its absence marks an earlier release, which those commands don't match. Ask your Anthropic account team for the current release. To bring a deployment that is already running up to the current release, follow the upgrade procedure for self-hosted Claude Managed Agents.